**Q: Our `deniedMcpServers` list had stopped some MCP servers that people added under Settings > Developer. After a Claude Desktop update they're running again in Chat and Cowork. Bug?**

It was a deliberate reversal. Claude Desktop v6.28899.2 (2026-11-19) changed Claude Code's managed `allowedMcpServers` and `deniedMcpServers` settings, the allow and deny lists for MCP servers, back to how they were before 6.6395.0. After that change, in Chat and Cowork the lists didn't apply to servers under Settings > Developer, so servers that they had stopped ran again.

To make the lists apply to those servers too, set `desktopMcpServersListScope` to `all`, in the same place where you set `allowedMcpServers` and `deniedMcpServers`.